**One control rejects updates after a settings change**

A translation agency's tooling developer updates several security statuses in claude.ai. One control will not save, and it is the one where a colleague wrote a long explanation last spring. That explanation is no longer visible. In between, the organization took on data-handling settings under which comments cannot be saved, an effect that a HIPAA-ready Enterprise plan's settings can have.

Both symptoms have the same cause. The status is a Security posture attestation, a record of how the organization stands on a control, and the explanation is its comment. A comment saved before such settings applied stays stored, but the Security posture page hides it. To protect the hidden text, the page usually refuses to save when someone attests to that control again. If the text might be needed, he should contact the Anthropic account team first.